YELLOW (Negotiate) is the middle rating in the GREEN, YELLOW and RED system that the `/review-contract` skill uses to flag contract deviations. The skill belongs to the Legal plugin in Anthropic's knowledge-work-plugins repository. A clause is YELLOW when it falls outside the standard position in the organization's playbook, its set of preferred contract terms, yet stays within a negotiable range. Such a term is common in the market but is not what the organization prefers. It requires attention and likely negotiation, but not escalation.